**Q: I was told every memory delete has to include a content hash or it gets rejected. True?**

That's mistaken. In the Claude API's Delete a Memory endpoint (beta), `expected_content_sha256` is an optional query parameter. A request to `DELETE /v1/memory_stores/{memory_store_id}/memories/{memory_id}` that leaves it out deletes the memory unconditionally, whatever its current content is.

The hash check applies only when you send the parameter. In that case the memory's current `content_sha256` must equal the 64-character lowercase hexadecimal value you passed, or the call fails with status 409 and deletes nothing. Omit it when the memory should go regardless of what it now contains.